Users of Ingrid's gardening assistant often stall after an answer, unsure what to ask next. She planned a second model call to invent a follow-up chip for the interface, but the TypeScript Agent SDK can supply one.

Setting `promptSuggestions: true` (the default is `false`) makes Claude Code emit a `prompt_suggestion` message after a turn. The message carries a predicted next user prompt and arrives in the stream that she already reads:

```typescript
for await (const message of query({
  prompt: "When should I prune roses?",
  options: { promptSuggestions: true },
})) {
  console.log(message);
}
```

Her interface must cope with a missing suggestion. Claude Code generates none for some turns, for example while the account is close to or at its usage limit, so the chip should simply stay hidden then.